**Q: Primary vs. secondary MCP release manager: what's the split? Can either one approve my proposal?**

SEP-3398, the Model Context Protocol (MCP) release cycle proposal accepted on 2026-10-14, makes the primary accountable for the release calendar, review scheduling, scope tracking, freeze coordination, SDK readiness, publication and communication. The secondary takes part in that same work, keeps the review queue and handoff notes up to date together with the primary, and learns the release procedures.

Holding the release manager role does not give anyone the power to accept your proposal. Release managers coordinate and escalate decisions. The authority to accept a SEP (an MCP proposal) or to grant an exception stays with the roles that SEP-3398 specifies for those decisions.